Linking a provisioned Cardputer to Claude Desktop does not depend on WiFi, because the BLE connection to Claude.app is a local one. The connect command is at Developer menu → Hardware Buddy → Connect. Before using it for the first time, turn on Help → Troubleshooting → Enable Developer Tools, a one-time step that stays in effect across later launches. The app on the device side of this link is Claude Buddy, installed by the m5-onboard skill in Anthropic's cwc-makers plugin.